**Q: What keeps `/math-proof:siege` from chasing ever-stronger theorems until the rounds run out?**

Two rules in the plan brief of the math-proof siege skill. First, the brief calls raising the goal "a judgment, not a duty": if nothing clearly more significant looks within reach, the judge concludes on the goal already proved. Second, a raised goal gets a limited trial measured in waves, a wave being one round's set of questions sent to workers. If the first two waves aimed at the raised goal produce no proof of it and no new route to one, the judge comes back to the proved goal at the next plan step and concludes. The wave sent in the round that made the raise counts as the first of those two.